"We're on AWS, so which models do we get?" asks a developer building marina software. Her agent has to update berth bookings in a harbor office's desktop program.

The question has two answers, because Amazon Bedrock and Claude Platform on AWS are separate platforms with different model lists. Her agent needs the computer toolset from the browser and computer use SDK toolsets (Python and TypeScript SDKs), which both platforms offer in beta through the Messages API.

| Listed on one AWS platform only | Models |
| --- | --- |
| Claude Platform on AWS | Claude Fable 5.2, Claude Opus 5.6, Claude Sonnet 5.6 |
| Amazon Bedrock | Claude Mythos 5.1, Claude Mythos 5 |

Wanting Claude Opus 5.6 points her to Claude Platform on AWS, and wanting Claude Mythos 5.1 points her to Bedrock. A model that both list, such as Claude Sonnet 5.5, leaves the choice open.